`agentpolicy ceiling keygen` makes the key that signs ceilings in the openshell-policy quickstart of anthropics/claude-quickstarts. A ceiling is the file that states the most network access any session of one kind of agent may hold, and the quickstart accepts none that is unsigned. The command is run on the policy owner's machine, not on the sandbox host, and it prints the entry to add to `policy/signers.yaml`.

```sh
agentpolicy ceiling keygen --key <file> --identity <you@corp>
```